Prompt caching in a Claude API agent loop can be checked from three fields in each response's `usage`. `cache_read_input_tokens` counts input served from the cache, and in an agent loop it should make up most of the input. Set it beside `input_tokens` plus `cache_creation_input_tokens`, as in this Python snippet:

```python
usage = response.usage
reads = usage.cache_read_input_tokens or 0
not_reads = usage.input_tokens + (usage.cache_creation_input_tokens or 0)
print(f"cache reads: {reads}, other input: {not_reads}")
```

When `reads` is small relative to `not_reads`, verify two things: that caching is engaged, and that the prompt prefix is identical from one request to the next.